**Q: Last time I tried, `setModel()` rejected any model id the CLI hadn't heard of. Is that still how it works in the TypeScript Claude Agent SDK?**

No, that behavior changed in version 0.3.268 of the TypeScript Claude Agent SDK. Before that release, `setModel()` refused a model id that the CLI didn't know locally, treating it as unrecognized. From 0.3.268, it confirms such an id with the API instead.

The confirmation happens the first time a session uses that id. So an id missing from what the CLI knows locally is no longer grounds for refusal on its own; the API is asked about it. If you still see the immediate "unrecognized" refusal, check whether you are running a version older than 0.3.268.